Some Claude API workloads on Claude Fable 5.2 and 5.1 or Claude Mythos 5.2 and 5.1 cannot use the `max_tokens: 0` keep-alive that refreshes a cache entry while idle. One kind sets `output_config.format` for structured outputs, and the other is submitted within a Message Batches request. Neither can be reshaped into an accepted keep-alive. When such requests share a prefix and start 5 to 60 minutes apart, the way to keep it cached is the 1-hour TTL (time-to-live), requested with `"ttl": "1h"` in `cache_control`.